`with-network-secrets` was added to Claude Code on the web in version 2.1.353 for cloud environment setup scripts. Placed before a command, it lets that command use the environment's network secrets, such as for a company's own registry.

```bash
with-network-secrets
```

The same release deprecated connections from cloud sessions to servers that support only DSA or the original Diffie-Hellman. Those connections end on or after January 4, 2027, and such servers should be updated by then.